**How should I handle the key for Claude Academy enrollments?**

*Just got an Enterprise Admin API key with `read:academy`. It's read-only course stuff, so fine to drop in a config file? Anything else to set up?*

Put it in a secrets manager instead. Whoever holds an Enterprise Admin API key with the `read:academy` scope can read your members' email addresses and their Claude Academy course records.

Anthropic's samples for the enrollments endpoint read the key from the `ANTHROPIC_API_KEY` environment variable, so the Python SDK client is created with no key in the code:

```python
client = anthropic.Anthropic()
```

As for setup, update your tooling. If you call this Claude Enterprise endpoint through an SDK or the `ant` CLI, you need the latest version.